**My UI has a sort toggle over a Claude API list. If the user flips direction halfway through, can I keep the cursor I'm holding?**

No. On Claude API list endpoints that support sorting, the `order` query parameter sets the sort direction to `asc` or `desc`. A `page` cursor, the opaque value from an earlier response that you pass to fetch an adjacent page, is only valid with the `order` it was created with. A cursor that came from an `order=asc` request has to be sent with `order=asc` again. When the user flips the toggle, discard the cursor, request the list afresh with the new `order`, and use the cursors from those responses. Sorting isn't universal, so check that your endpoint supports `order`.